A theater company's Go backend uses one Claude client, with an API key, to format scripts. Calls for a guest production must go out with a token instead. The existing code attaches the token to the call and strips the key header by hand.

Go SDK v2 needs only the first part. A credential option passed on a request replaces the client's credential for that request:

```go
// v1
client.Messages.New(ctx, params, option.WithAuthToken(token), option.WithHeaderDel("X-Api-Key"))

// v2
client.Messages.New(ctx, params, option.WithAuthToken(token))
```

Delete the `option.WithHeaderDel("X-Api-Key")` call. Don't change it to `Authorization`, because removing that header would remove the token. Other requests continue to use the client's key. To send a different key on one request, pass `option.WithAPIKey(otherKey)` in the same position.